**Runbook: Helm rollout of self-hosted Claude Managed Agents to a `rawPredict` gateway**

Use this runbook when your servers run on Kubernetes and your model gateway accepts the `rawPredict` format of Claude Models on Google Cloud (Google managed), with one long-lived key.

**Step 1. Name the key's variable.** Build the name from capital letters, digits, and underscores. The server chart rejects a name that it or the server already uses for another purpose, such as `HTTPS_PROXY`. This runbook uses `LLM_GATEWAY_KEY`.

**Step 2. Fill the Secret first.** Store the key under that name in the `cma-server-upstream` Secret, which is named differently if your server values file has `earlierNames: true`. Finish this before `helm install` or `helm upgrade`. A new server pod won't start until the Secret holds the key.

**Step 3. Write the settings.**

```yaml
inference:
  provider: gateway
  gateway:
    url: "https://llm-gateway.example.com/v1/projects/my-project/locations/global/publishers/anthropic/models/{model}:rawPredict"
    format: vertex-raw-predict
    model_map:
      claude-opus-5-6: "claude-opus-5-6"
      claude-sonnet-5: "claude-sonnet-5"
  credentials:
    supplier: env
    env: { var: LLM_GATEWAY_KEY }
    send_as: { header: x-api-key }
```

**Step 4. Check the file.**

* The URL ends in `/{model}:rawPredict`.
* Every model that an agent can name has a `model_map` entry, even where both IDs match, because the server refuses a model with no entry.
* Each `model_map` value is quoted and has no colon in it.
* `env` holds the variable's name, never the key, and it matches the name in the Secret. The chart passes that variable to the servers.
* `send_as` names the header that the gateway reads. Drop the line if the gateway expects `Authorization: Bearer <key>`.

**Step 5. Run Helm.** The server authenticates with the gateway's key and gets no Google credential.